**Reviewing a worker's AWS permissions before launch**

An administrator checking access for a Claude Managed Agents (beta) self-hosted worker on Claude Platform on AWS should find a custom policy and a managed policy on the same IAM principal. The custom policy, which your team writes, has to allow both `sts:GetWebIdentityToken` and `sts:TagGetWebIdentityToken`, actions from AWS Security Token Service. Granting only one of the pair leaves the setup incomplete. The managed policy to look for on that principal is named `AnthropicSelfHostedEnvironmentAccess`.